**`sshHostAllowlist` and jump hosts in Claude Desktop**

`sshHostAllowlist`, in claude.ai admin settings and in Claude Code's managed settings, began covering a session's jump hosts with a breaking change in Claude Desktop v3.1623.0 (2026-10-20). Each `ProxyJump` host, and the host in a `ProxyCommand` written as follows, must be on each list that is set, by its `HostName`:

```
ssh -W %h:%p host
```

Where claude.ai admin settings apply, a host missing from the list in the computer's own managed settings is refused, whatever admin settings allow. An empty or malformed list there turns SSH off. If the computer has no list, only the admin settings list applies.